**Postmortem: one more tool pushed a Claude Opus 5.5 request over a schema limit**

*Summary.* A calendar assistant on Claude Opus 5.5 sent four tools with `strict: true`, the setting that makes tool inputs follow their JSON schema. Adding a fifth small tool took the request past a structured outputs complexity limit.

*Cause.* Each existing tool had six parameters missing from `required`, which makes them optional. Reviewers had judged the tools one at a time and found each simple. On Claude 5.5 and earlier models, though, the limits are measured on the combined total of all strict schemas in one request. Four tools times six optional parameters already equaled the cap of 24, so the new tool's two optional fields made 26.

*Limits in force on these models, alongside additional internal limits:*

- 20 strict tools per request; non-strict tools are not counted.
- 24 optional parameters across strict tool schemas and JSON output schemas.
- 16 parameters with union types.

*Fix.* The team moved parameters into `required` wherever possible, the recommended response both to the optional parameter limit and to the error `Schema is too complex for compilation.` The API compiles schemas into a grammar, and each optional parameter roughly doubles a portion of that grammar's state space. A reminder interval that always had a reasonable default became required, with Claude supplying the default explicitly.

*Rejected alternative.* Converting all 26 parameters to required fields that allow `null` would have broken the union limit. Type arrays such as `"type": ["string", "null"]` count toward the 16, as does `anyOf`, and these parameters are especially expensive because their compilation cost is exponential.